The Benevity connector, which gives Claude access to Benevity's database of verified nonprofits, is available to all users on paid Claude plans: Pro, Max, Ultra, Team, or Enterprise. It requires no Benevity account and no authentication, so a subscriber on any of those five plans does not need Benevity credentials to begin researching charitable organizations.